Marta maintains appointment software for a group of veterinary clinics, and she has a small MCP server that answers questions about open slots. She wants to put it behind a tunnel for use with Claude Platform this weekend and assumes that her existing account is enough to begin.

The feature she wants is MCP tunnels, and on Claude Platform it is in research preview. Trying it starts with an access request, which she submits at https://claude.com/form/mcp-tunnels before working through the Docker Compose deployment.

A colleague mentions that the clinic group's head office uses Claude Enterprise. That product has its own offering, MCP tunnels in Claude Enterprise, which is covered separately. Since Marta is building on Claude Platform, the research preview and its request form are what apply to her.